**`canUseTool` is skipped under Claude Code's `denyInsteadOfPrompting`**

*I approve tool calls programmatically through a `canUseTool` callback. After setting `denyInsteadOfPrompting`, it never fires. How do I approve from code now?*

That's expected. When `permissions.denyInsteadOfPrompting` is `true` (Claude Code v2.1.319 or later), Claude Code doesn't consult permission hosts, meaning neither your `canUseTool` callback nor the tool named with `--permission-prompt-tool` gets asked.

Move your approval logic into a `PermissionRequest` hook, which can still answer for most calls that would have prompted. It won't see all of them, though: Claude Code denies some calls before asking any hook. One example is `rm -rf ~` in `auto` mode when there's no ask rule covering it. Calls approved by an allow rule, your permission mode, or auto mode's classifier go through regardless.